**Every cost knob checked except the words**

After adding caching and shrinking uploads, the solo developer of a crossword hint service on the Claude API assumes the input side is finished. She has never reviewed the long instruction text, written for an older model, because she cannot tell which sentences are outdated.

Prompt text is an input-token cost lever of its own. The `prompt-audit` subcommand covers it by auditing prompts, skills and tool descriptions, and its pattern tables are the reference for what counts as dated prompt text. It produces two things: a report and a proposed diff. The `/claude-api cost-optimize` workflow runs this audit as one part of input-token hygiene and folds both outputs into its own deliverables.

Skipping the audit is reasonable when the prompt surface is small and was audited recently. Her prompt is long and has never been audited, so the exception does not apply.